**Q: My project's plugins vanished from my SSH sessions in Claude Desktop's Code tab, and one plugin that the project disables suddenly showed up. What changed?**

Both symptoms come from one breaking change. Claude Desktop v6.28899.2 (2026-11-19) made SSH sessions in Code ignore a project's plugin settings on your computer. That had two effects:

- Plugins installed at project or local scope no longer reached the same path on the SSH host. Install them on the host, or install them at user scope.
- User-scope plugins that the project had turned off began reaching the host, unless managed or user settings stopped them.

To keep the unwanted plugin out of SSH sessions, turn it off in user or managed settings, since the project's setting on your computer is ignored.